**Q: I had Revalidata Contracts filed in my head as a lease-only tool. I've got a mortgage, an insurance policy and a stack of HOA paperwork. Am I out of luck?**

No, it covers more than leases. According to its listing in the Claude plugin marketplace, Revalidata Contracts reads seven kinds of document: leases, mortgages, insurance policies, HOA documents, purchase agreements, construction contracts and loan modifications. Your mortgage, insurance policy and HOA documents all fall among the types it names. For any of them, the plugin's stated job is to list each deadline and critical date that it finds. The same listing warns that Revalidata can miss dates, and says the frequency is measured and published at https://revalidata.com/accuracy.